To keep a wall display short, an engineer at a call-center operator wants only the failing Claude security controls. She appends `?rating=failed` to the URL in her low-code workflow tool and gets a 400. A colleague removes the filter in a fresh request, sends only the key header, and gets a 400 too.

These are two separate rules of the Compliance API's Security posture endpoint. It accepts no query parameters, and a request with any parameter returns 400. It also requires the `anthropic-version` header, and a request without it returns 400. A request that satisfies both rules looks like this:

```bash
curl --fail-with-body -sS \
  "https://api.anthropic.com/v1/compliance/organizations/91012d09-e48b-438e-a489-1bebfd8fa6f9/security_posture" \
  -H "x-api-key: $ANTHROPIC_COMPLIANCE_ACCESS_KEY" \
  -H "anthropic-version: 2026-10-21"
```

The filtering then moves into the workflow, which keeps the `controls` entries whose `rating` is `failed`.